A reminder banner lasting about seven days follows when a person accepts an invite to a Claude organization and skips the prompt about their personal account; that prompt and banner belong to Team plans. People who join an Enterprise organization won't be asked at all. If they want to migrate their personal Claude account, they open Settings > Account and use "Close your personal account" to begin.